Which part of the exchange has to match a schema: the arguments Claude sends to a tool, or Claude's reply itself? For tool arguments, the Claude API setting is `strict: true`, known as strict tool use. For the reply's format, the setting is `output_config.format`, known as JSON outputs. Together the pair is called structured outputs. A weather tool opts in to strict tool use like this:

```json
{
  "name": "get_weather",
  "description": "Get current weather for a location",
  "strict": true,
  "input_schema": {
    "type": "object",
    "properties": {"location": {"type": "string"}},
    "required": ["location"],
    "additionalProperties": false
  }
}
```

CMEK organizations cannot use either setting with Claude Fable or Claude Mythos models.